**The Claude Opus 5.6 overview page**

The overview page for Claude Opus 5.6, at platform.claude.com/docs/en/models/opus-5-6/overview, is where Anthropic documents three kinds of reference information about the model: its model IDs, its limits and its prices. Two companion pages handle other topics. "What's new in Claude Opus 5.6" lists the changes from Claude Opus 5.5, and the Claude Opus 5.6 migration guide explains what to change in code.